Uploads to the Claude API's code execution tool, which runs Claude's code in a sandboxed container, are supported in three categories. Data files cover CSV, Excel (.xlsx and .xls), JSON and XML. Images cover JPEG, PNG, GIF and WebP. Text files include .txt, .md, .py and .js, and that last list is a set of examples rather than a complete enumeration.